The worker in the OpenShell quickstart for Claude Managed Agents is the command `ant beta:worker run`, which executes inside a session's NVIDIA OpenShell sandbox. Its access to Anthropic consists of six routes on `api.anthropic.com`. Four of those routes concern the worker's own session. The remaining two concern work items in its own environment, the self-hosted work queue from which the session was claimed.